**The allowed postMessage origin for Zoom Phone Smart Embed**

`https://applications.zoom.us` is the origin that a Zoom Phone Smart Embed integration should allow for postMessage, the browser mechanism for passing messages between a page and an iframe. The Zoom Phone skill in the Zoom plugin for Claude (partner-built, in anthropics/knowledge-work-plugins) recommends recording that origin in the `.env` file, under the name `ZOOM_PHONE_SMART_EMBED_ORIGIN`.

```
# allowed postMessage origin (recommended)
ZOOM_PHONE_SMART_EMBED_ORIGIN=https://applications.zoom.us
```